**`workflow_run.*` events**

`workflow_run.*` events appear on the event stream of a Claude Managed Agents session and let a developer follow each workflow run. They belong to dynamic workflows, in beta since October 9, 2026. A workflow is a program written by the agent that runs many agents in phases and combines what they produce. A workflow run is the server's background execution of that program. To guide when a run starts, put instructions in the agent's system prompt.